**Q: I gave my Claude Agent SDK agent a JSON Schema for its answer, and sometimes it just doesn't come back with valid data. What usually goes wrong?**

Structured outputs in the Claude Agent SDK (the `outputFormat` option in TypeScript, `output_format` in Python) fail when the agent cannot produce valid JSON that matches your schema. There are three typical reasons. The schema may be too complex for the task you assigned. The task itself may be ambiguous, so the agent has no clear answer to fit into the schema. Or the agent may use up its retry limit while trying to fix validation errors, since the SDK re-prompts on a mismatch only a limited number of times. When validation never succeeds within that limit, you get an error result instead of structured data.